**Q: I assumed the Kuliko AI plugin could only generate study material, with no tools for saving anything. Is that right?**

No. The Kuliko AI plugin for Claude has three tools with "save" in their names: `save_flashcards`, `save_notes` and `save_html_artifact`. They sit alongside `generate_learning_resources` for generating study material and `list_learning_resources` for listing it. That makes five tools for generating, listing and saving. Kuliko's listing in the Claude marketplace says that the product turns notes, PDFs, slides and documents into flashcards, quizzes, summaries and mind maps, and that study materials stay connected to your Kuliko account.